The m5-onboard skill, part of the cwc-makers plugin in Anthropic's claude-plugins-official GitHub repository, provisions an M5Stack ESP32 device in six stages. Detect and Identify both run in `detect.py`, Fetch firmware runs in `fetch_firmware.py`, and Flash runs in `flash.py`. The last two stages are optional: Install apps uses `install_apps.py`, and Smoke test uses `smoke_test.py`, which performs an I2C scan, shows an LCD test pattern, beeps the speaker and reads the buttons.